To help make sure that the account a person sees is the one that connects to Claude, a connector using the beta for signing in with Claude guards the page where access is granted. It refuses to be framed by other sites. It also accepts approval through a form submitted with `POST`, covered by cross-site request forgery (CSRF) protection whose token is tied to the session. The form in question is the allow button on the connector's permission screen.